Yuki is designing an enclosure for a garden moisture sensor with Claude. She needs to know the gap between two screw posts, she can't see whether the battery compartment is clear inside the closed box, and she liked the lid better two revisions ago.

All three needs are covered by tools inside a Claude 3D Builds artifact (3D Builds is in beta on Pro, Max, and Ultra plans). Clicking "Measure" lets her check a distance such as the post gap. To look inside the design, she clicks "Section" or "Explode." To go back to the earlier design, she clicks the version number at the top of the artifact, which looks like v3, chooses the version she wants, and clicks "Restore this version."